`GET /v1/compliance/organizations/{org_uuid}/user_preferences` is a beta endpoint of the Claude Compliance API. It lists the personal preferences of an organization's current members. Its one path parameter, `org_uuid`, is a string holding the UUID of the organization to query. The preferences it returns are each member's "Instructions for Claude" text and Cowork "Global instructions" text, and the organization must be an Enterprise organization.

```
GET /v1/compliance/organizations/{org_uuid}/user_preferences
```